**A model for subagents**

An agent system that hands many small tasks to subagents makes a large number of model calls, and slow calls add up. Routing requests, assigning labels, and pulling fields out of text share this profile of high volume and low tolerance for delay. On Claude Platform, the model designed for such work is Claude Haiku 5.5, rated Fastest among current Claude models. Expect real latency to vary with longer prompts, longer outputs, or a different thinking effort.